Encrypted data your team can't read and review material it can read both need a destination under Enterprise Frontier Safeguards (EFS), now in beta. Plan on a single bucket, because a different second bucket might not receive the readable items even if the save succeeds. When it stores the encrypted Sealed Safety Data in your cloud account, it acts as the Safety data bucket. When it takes in readable Transcripts and Safety Cases, it acts as the Case bucket.